A sales director has a client meeting tomorrow morning and wants a short, formatted company briefing he can open in Word, filled with current figures.

The Tearsheets skill in the S&P Global Plugin is built for this. It generates a tearsheet, a formatted company document of one to two pages, as a Word file populated with live data from S&P Capital IQ. He asks for it in plain language. The plugin's README, in the `anthropics/financial-services` GitHub repository, gives this example prompt:

```
Generate a business development tearsheet for Palantir.
```

The skill requires an S&P Global LLM-ready API subscription. The README also says generated outputs and data are not guaranteed to be correct and that LLM outputs should always be verified, so he should check the figures before the meeting.